**`Read` output types `"notebook"` and `"pdf"` (Python Agent SDK)**

`"notebook"` and `"pdf"` are two output types of the `Read` tool in the Claude Agent SDK for Python. A `"notebook"` result has a `file` object with `filePath` and `cells`, the list of notebook cells. A `"pdf"` result has a `file` object with `filePath`, `base64` (the Base64-encoded PDF data) and `originalSize`, measured in bytes.

```python
{"type": "notebook", "file": {"filePath": str, "cells": list}}

{"type": "pdf", "file": {"filePath": str, "base64": str, "originalSize": int}}
```